Twenty-one minutes passed between an engineer tagging Claude and Claude having a pull request open, and the change merged the same afternoon. The report behind it was that some of an AI agent's finished answers were not getting through to users. This happened at Campfire, maker of an AI-native ERP for finance teams, and it appears as an on-call example in Anthropic's November 2026 Claude Tag guide for startups.